**Having both Bash and PowerShell tools in Claude Code on Windows**

Installing Git for Windows doesn't mean giving up PowerShell: Claude Code can offer its PowerShell tool next to Bash. Whether it is already active depends on how you connect. People with claude.ai or Console accounts have it without changing anything. In an Amazon Bedrock, Google Cloud's Agent Platform, or Microsoft Foundry session, you enable it by setting `CLAUDE_CODE_USE_POWERSHELL_TOOL=1`. To disable the PowerShell tool, set the same variable, `CLAUDE_CODE_USE_POWERSHELL_TOOL`, to `0`.